Priya automates onboarding for a tutoring company. Her script opens a Zoom account for each new tutor and books a first session. When the booking fails, an unused account is left behind.

The "User and Meeting Creation Chain" guide, part of the partner-built Zoom plugin in the anthropics/knowledge-work-plugins GitHub repository, handles this with a rollback, meaning it undoes the earlier step. Its function `provisionUserWithMeetingSafe` calls `createUserAutoActivate`, then `createMeetingForUser`. The user is deleted only if it was created and the error message includes the word "meeting". The original error is then rethrown.

```javascript
async function provisionUserWithMeetingSafe(userInfo, meetingInfo) {
  const accessToken = await getAccessToken();
  let createdUser = null;

  try {
    createdUser = await createUserAutoActivate(userInfo, accessToken);
    const meeting = await createMeetingForUser(createdUser.id, meetingInfo, accessToken);
    return { success: true, user: createdUser, meeting };
  } catch (error) {
    if (createdUser && error.message.includes('meeting')) {
      console.log(`Rolling back: deleting user ${createdUser.id}`);
      try {
        await deleteUser(createdUser.id, accessToken);
      } catch (deleteError) {
        console.error('Rollback failed:', deleteError.message);
      }
    }
    throw error;
  }
}
```